A model ID ending in `20250514` points to one of two models retired together on Jun 15, 2026: `claude-opus-4-20250514` is Claude Opus 4 and `claude-sonnet-4-20250514` is Claude Sonnet 4. A third Claude 4-series retirement came on Aug 5, 2026, for `claude-opus-4-1-20250805`, Claude Opus 4.1. These dates apply to the Claude API, Microsoft Foundry, Claude Platform on AWS and Anthropic managed Google Cloud, but not to Amazon Bedrock or Google managed Google Cloud.